**Q: Which values from the Linked billing code exchange go in our secrets store and which go in the regular database?**

The response from `auth.claude.com` in Linked billing (beta) holds up to three values. `connection_id` is the connection's ID. Keep it with the customer's record so that your back end can end the connection later.

The two tokens are stored as secrets. `access_token` is the customer's own token, separate from your operator service account's, and it can bill only this customer, for up to 1 hour. `refresh_token` gets new access tokens, and you receive it only if you asked for the `offline_access` scope.

Don't plan a column for the linked organization based on this response, because it doesn't say which Claude organization the customer linked.